# Worked Example: Three Stumbles While Installing Claude Code in PowerShell

A developer on Windows opens PowerShell to install Claude Code and pastes this line:

```batch
curl -fsSL https://claude.ai/install.cmd -o install.cmd && install.cmd && del install.cmd
```

PowerShell replies `The token '&&' is not a valid statement separator`. That line is the installer for CMD, the other Windows shell, so the PowerShell installer is needed here.

On the second try she types `irm https://claude.ai/install.ps1` and presses Enter. Script text scrolls past and nothing installs, because `irm` on its own prints the downloaded script. The output has to be piped to `iex` to run. CMD has a matching trap: leaving `-o` off `curl -fsSL https://claude.ai/install.cmd` displays the batch script instead of saving it.

Her third attempt uses the full command, `irm https://claude.ai/install.ps1 | iex`, and stops with:

```text
Failed to download binary: The process cannot access the file ... because it is being used by another process
```

The installer was unable to write to `%USERPROFILE%\.claude\downloads`. The usual explanations are an earlier install attempt that is still running, or antivirus software scanning a partially downloaded binary in that folder. She closes any other PowerShell windows running the installer, gives the antivirus scan time to release the file, and then removes the folder and reruns the installer:

```powershell
Remove-Item -Recurse -Force "$env:USERPROFILE\.claude\downloads"
irm https://claude.ai/install.ps1 | iex
```